No prompt from the user is needed to restart a Claude API turn that paused during server-side tool use, such as web search or code execution. A filler message like "Continue." should be left out: the resume request for a `pause_turn` response ends with the appended assistant message itself. The API knows to carry on because it finds a trailing `server_tool_use` block in that message.